**Q: I'm new to this. Why does the owner-liveness-sweep action in claude-plugins-community care about GitHub account ids at all? Isn't checking the username enough?**

A username can end up belonging to a different account, while the id can't move that way. The README for `owner-liveness-sweep` in anthropics/claude-plugins-community explains that GitHub account ids are stable for the life of an account. So when an owner login resolves to an account id other than the one recorded in the committed baseline, the README's conclusion is that the login was released and then re-registered. The name looks the same, but the account behind it is different. The sweep labels this case `identity_changed`, fails the run, and calls for every entry under that login to be reviewed before any further bumps.